The code execution tool on the Claude API runs in server-side sandbox containers, where Claude executes Bash commands and works with files. Container data is retained for up to 30 days. That data includes execution artifacts, uploaded files and outputs, and the retention applies to all data processed within the container environment.